`ZoomMtg.join()` enters a meeting in Client View of the Zoom Meeting SDK for Web. The quick start passes it `signature` from the auth endpoint, `meetingNumber`, `userName`, `passWord`, and `success` and `error` callbacks. Once joined, two further calls retrieve meeting information.

```javascript
ZoomMtg.join({
  signature: signature,       // From your auth endpoint
  meetingNumber: '1234567890',
  userName: 'User Name',
  passWord: 'meeting-password', // Capital W!
  success: (res) => {
    console.log('Joined meeting:', res);
    ZoomMtg.getAttendeeslist({});
    ZoomMtg.getCurrentUser({
      success: (res) => console.log('Current user:', res.result.currentUser)
    });
  },
  error: (err) => {
    console.error('Join error:', err);
  }
});
```